**Team plan admin hunting for the Enterprise Analytics API**

*Hi all! A colleague said the Claude Enterprise Analytics API reports Claude Code activity for claude.ai users. We're on the claude.ai Team plan, which seems close enough to Enterprise. How do I switch it on?*

You can't on that plan. The Claude Enterprise Analytics API reports Claude Code activity for Claude Enterprise organizations and isn't offered on other plans, Team included.

Two options remain for following your subscription Claude Code usage. The Analytics dashboard in claude.ai is available on Team and Enterprise plans. OpenTelemetry export works on any plan.

The similarly named Claude Code Analytics API won't fill the gap. It doesn't return usage from subscription sign-ins, and it belongs to the Admin API, which isn't available to organizations on the claude.ai Team plan.